Provisioning a cloud environment for Claude Managed Agents (beta) from Java means nesting three builders. The innermost, `BetaLimitedNetworkParams`, describes network access. It goes into `BetaCloudConfigParams` through `.networking(...)`, and that goes into `EnvironmentCreateParams` through `.config(...)`, next to `.name(...)`. The finished parameters are submitted to the Anthropic Java SDK method `client.beta().environments().create`.

```java
var network = BetaLimitedNetworkParams.builder()
    .allowPackageManagers(true)
    .allowMcpServers(true)
    .build();

var environment = client.beta().environments().create(EnvironmentCreateParams.builder()
    .name("my-dev-env")
    .config(BetaCloudConfigParams.builder().networking(network).build())
    .build());
```